**Claude found a message from a Slack channel we never added it to. How, and does that mean it's working in there now?**

It most likely came from workspace search. Claude Tag can find messages by keyword in public channels it isn't a member of, using the same search any Slack user has. Finding a message is broader than being able to act there: Claude works only in channels it has been added to. To have it participate directly, send this from inside the channel:

```
/invite @Claude
```

Two limits apply. Workspace search is unavailable in channels that include guests, and an admin can restrict search to the channels Claude is in.